An internal guild at a video game studio meets monthly, and this month's host builds dialogue tools for narrative designers. He already follows Anthropic's reference when tuning prompts for Claude. For the meeting he wants reading on the broader skill of writing good instructions for a language model, less tied to one model family.

Anthropic has a blog post for that purpose, "best practices for prompt engineering," at https://claude.com/blog/best-practices-for-prompt-engineering. It is the resource that Anthropic recommends for general prompt engineering craft beyond techniques specific to Claude.

The title is easy to confuse with "Prompting best practices," a separate page in the Claude Platform documentation. That page is the living reference for prompting techniques and for model-specific tuning of Claude's latest models. The host assigns the blog post for the discussion of general craft and keeps the documentation page for the studio's Claude work.